`ant auth login` is the CLI command that signs a developer in to the Claude API on their own computer.

```bash
ant auth login
```

Other locations call for other methods. Workload Identity Federation serves CI and servers that have an identity provider. Anywhere else, the options include App Attest, for an iOS or macOS app, and a Developer API key. Code that reaches Claude through a cloud platform uses that platform's own credentials.